**Two disk checks ahead of any score**

Before a score from a `/claude-api hillclimb` round is passed to the user, two things are looked up on disk. With 25 cases repeated twice against a Claude-powered app, the first check is for 50 rows (N×R) in `vN/results.jsonl`. The second is that `vN/summary.json` is present. These checks are needed because a runner can exit with incomplete output, and the exit alone is what triggers the background `Bash` completion notification.